**Claude Projects compared with Skills**

Claude Projects provide static reference material that is always loaded, according to Anthropic's "Skills explained" guide (March 5, 2026). They suit background knowledge and context that should inform all conversations about a specific initiative. Skills work differently: they hold procedural knowledge and executable code that activate only when relevant. Because this expertise loads on demand, the guide says, Skills save the context window.